CMEK content preservation, in which Anthropic keeps specific records under Anthropic-managed encryption instead of a customer-managed encryption key (CMEK), comes with process requirements. Except for CSAM screening, it needs a human reviewer's explicit decision and follows Anthropic's retention policy for commercial data. For every instance, a Compliance API Activity Feed event is generated, and that event carries a reason code conveying the purpose of the preservation.